**Q: go get command for the Claude API SDK?**

Run this to add the Anthropic Go SDK to your project:

```bash
go get github.com/anthropics/anthropic-sdk-go/v2
```

The path has three parts worth checking when you type it by hand: the GitHub organization is `anthropics`, the repository is `anthropic-sdk-go`, and the path ends in `/v2`. Your Go source files import the SDK with that same path, `"github.com/anthropics/anthropic-sdk-go/v2"`. Once it is installed, you can create a client with `anthropic.NewClient()` and start sending requests to the Claude API.